Three kinds of work in the Canopy app share two traits: they may be broken into sub-tasks and they link to a parent epic. Defects, frequently urgent or high priority and shown in red/terracotta, are filed as bugs. Technical work items, sized in story points or in time, are filed as tasks. User-facing features or requirements of the form "As a user, I want X so that Y", sized in story points, are filed as stories. The definitions appear in the Canopy build plan in Anthropic's archived riv2025-long-horizon-coding-agent-demo repository.